# Flags, fields and types in the computer-use-best-practices quickstart

The macOS reference agent in Anthropic's computer-use-best-practices quickstart (claude-quickstarts repository) accepts adjustments in two forms: command-line flags and configuration fields.

Flags are passed to `python -m computer_use`. The `--model` flag offers `claude-haiku-4-5`, `claude-sonnet-4-6`, `claude-opus-4-6` and `claude-opus-4-7`. The `--thinking` flag takes one of `off`, `low`, `medium`, `high` or `max`. The README also lists `--max-iters N` and `--skip-preflight` among its useful flags.

Configuration fields are gathered in one place, the `Config` dataclass in `constants.py`, which holds all tunable knobs. One instance of it, `constants.cfg`, is the active one. Other code obtains a setting by reading `cfg.<field>`, which leaves the project with a single source of truth.

Overrides often arrive as strings, for example through environment variables named `CU_<FIELD_NAME>`. The quickstart coerces each string value to the type that the field declares:

| String | Result |
|---|---|
| `"true"` | `True` |
| `"80"` | `80` |
| `"1280x720"` | `(1280, 720)` |
| `"none"` | `None`, for optional ints |

The browser viewport shows the rule at work. In the command below, the string `1280x720` is converted into a tuple:

```bash
CU_BROWSER_VIEWPORT=1280x720 python -m computer_use "..."
```

The agent started by such a command can move the real mouse and type on the real keyboard, and the README strongly discourages running it outside a virtual machine.